"Active (legacy)" is the lifecycle status that Claude Opus 4.6 holds. The model is still available for use, although Claude Opus 5.6 is now the current Opus model. Two dates frame its life: it was released on February 5, 2026, and its retirement will come no sooner than February 5, 2027. The second date is a lower bound, so it does not fix the day on which the model is retired.